**Can I switch my bucket from S3 to Cloud Storage on my own?**

No, that move starts with a conversation. Because the number of buckets is limited by Anthropic, an organization on Claude Platform that wants to replace its Amazon S3 bucket with a Google Cloud Storage bucket needs to bring in its Anthropic account team. This applies to customer-owned storage, meaning a bucket that you own and connect for your workspaces, under the Enterprise Frontier Safeguards beta.